Message threads and the tool runner both have conditions when used with `fallbacks`, the field for the Claude API's server-side fallback beta. In a message thread, send `fallbacks` on every request or on none. A turn that a fallback model wrote isn't stored, and the API might skip a fallback model. The tool runner works with `fallbacks` without streaming, but a stream can fail after a fallback.